**Q: Weird one. My Python `query()` loop in the Claude Agent SDK just ends. No exception, no traceback, and some of the messages I sent never got an answer. Since nothing was raised, I assume this isn't a known error?**

It is a known symptom. A Python `query()` loop that stops without an exception before all of your messages are answered is classed as a streaming input problem in the Claude Agent SDK, so streaming input is the area to investigate.

Three visible messages belong to the same group: `Operation aborted`, `Claude Code process aborted by user`, and `Prompt stream failed; closing stdin`. If any of those turns up in your output, treat it as a streaming input issue as well.